`az account get-access-token` is the Azure CLI command that obtains Microsoft Entra ID tokens for Claude in Microsoft Foundry.

```bash
az account get-access-token
```

Installing the Azure CLI is optional in general. One case changes that. In Ruby, Entra ID authentication works by passing the client a token provider, and the provider that Anthropic documents for Ruby takes its tokens from the Azure CLI. Using that provider requires the Azure CLI to be installed.